Errors are checked at two points when a Go program streams from the Claude API while both printing text and building the full message. One check runs per event inside `for stream.Next()`, on the result of adding that event to an `anthropic.Message{}`. The other runs after the loop. In the Anthropic Go SDK, the first error comes from `message.Accumulate(event)` and the second from `stream.Err()`, on a stream opened with `client.Messages.NewStreaming`.

```go
message := anthropic.Message{}
for stream.Next() {
	event := stream.Current()
	if err := message.Accumulate(event); err != nil {
		panic(err)
	}
	if e, ok := event.AsAny().(anthropic.ContentBlockDeltaEvent); ok {
		if d, ok := e.Delta.AsAny().(anthropic.TextDelta); ok {
			print(d.Text)
		}
	}
}
if stream.Err() != nil {
	panic(stream.Err())
}
```